**`Fn::Select` error in the EFS CloudFormation deploy**

An `Fn::Select` error that stops the CloudFormation deploy at once means the stack's name and `RoleDigest` don't match. It can occur while setting up an Amazon S3 bucket as customer-owned storage for Enterprise Frontier Safeguards (EFS), which is in beta. Nothing changed, so run the command from the Claude Console's **Connect storage** dialog exactly as shown. If you were updating a stack with another name, keep it as it is and contact your Anthropic account team.